The first request after a compaction was the cheapest moment for cache-invalidating changes in an Anthropic measurement on an earlier Claude model, one that does not run the prefix check. Long issue-triage sessions switched from low to default effort and added one tool. Doing so there cost $0.75 USD per session, against $0.95 USD mid-session and $0.92 USD on the request that triggered the compaction, which still carried the full conversation and rewrote it to the prompt cache. Accuracy differences were within run-to-run noise.